Guardrails and human review were the common design requirement for three separate uses of Claude described by Anthropic on October 21, 2026. Claude would be the basis of agentic client solutions built through a dedicated Anthropic Business Unit and Center of Excellence, would be embedded in HCLSoftware products, and would be integrated into the AI Force platform for running clients' IT services. The company doing all three was Anthropic's partner HCLTech.